Because the token Kubernetes projects into an AKS pod does not come from Microsoft Entra, the pod must convert it to stay on the Entra-mediated route to the Claude API. It trades the projected token for an Entra access token through a federated `client_credentials` grant at `https://login.microsoftonline.com/<TENANT_ID>/oauth2/v2.0/token`. The result becomes the identity token supplied to the Anthropic SDK, and its claims are the ones the Anthropic federation rule checks. In Workload Identity Federation with Entra Workload Identity, this sequence is the two-hop exchange.